The Zoom Video SDK Flutter wrapper has four layers, according to the video-sdk skill of the partner-built Zoom plugin in Anthropic's knowledge-work-plugins repository. The first is the core platform wrapper, made up of `ZoomVideoSdk` and the platform channel. Next comes the session object, along with the state models for users and sessions. Domain helpers form the third layer, and an event channel is the fourth.